**What the service records about each desktop install**

An endpoint engineer deploys Claude Desktop to Windows and Mac laptops across several organizations in Claude for Government. A help desk lead, writing an onboarding sheet for staff, asks him what the service notes about each installation.

Release 2026.12.09.1 supplies the details. It changed the Claude for Government service to record three things about what each member runs: the Claude Desktop version, the operating system, and the installer type. The service counts these by organization.

Device settings are handled more narrowly. Since that release, the service also counts the names of any device settings that the app reports, but not their values. For the onboarding sheet, the engineer writes that version, operating system, and installer type are recorded per member and counted by organization, and that reported device settings are counted by name only.